`prefix_diff.py` is a Python 3 script in the Claude API preserved-thinking migration workflow. It diffs consecutive request bodies, looking at the parts that the preserved-thinking check compares: the top-level `system` prompt, the set of `tools`, and the messages before a `thinking` block. Each difference is named in the API's own vocabulary. With the `--scan` option, it greps a repository for the usual causes of such edits. The check applies to models with preserved thinking, such as Claude Fable 5.1 and Claude Mythos 5.1.